**Q: How do I add a memory to an existing Bedrock memory store in Go?**

Call `client.Beta.Bedrock.MemoryStores.Memories.New`, a beta method in the Anthropic Go SDK (anthropic-sdk-go). Its arguments are a context, the ID of the memory store as a string, and a params value of type `anthropic.BetaBedrockMemoryStoreMemoryNewParams`.

```go
// params is an anthropic.BetaBedrockMemoryStoreMemoryNewParams
memory, err := client.Beta.Bedrock.MemoryStores.Memories.New(ctx, memoryStoreID, params)
if err != nil {
	return err
}
```

The method sends `POST /v1/memory_stores/{memory_store_id}/memories` and returns `(*anthropic.BetaManagedAgentsMemory, error)`. Watch the nesting: `client.Beta.Bedrock.MemoryStores.New` creates a whole store through `POST /v1/memory_stores`, whereas `MemoryStores.Memories.New` creates one memory inside a store that you identify by its ID.